An internal developer at an architecture practice maintains the endpoint that hands each employee their own settings for the Claude Office add-in. The admin has sent her a finished list of feature rules, and she is unsure whether to wrap it in quotes or restructure it.

Neither is needed. Her endpoint is what the `claude-for-msft-365-install` plugin calls bootstrap, a hosted source of per-user MCP servers, skills or dynamic config. When an admin uses per-user bootstrap, the `access_policies` array, the JSON list of allow and deny statements that could otherwise be given to the manifest, goes into the bootstrap configuration unchanged. It is written there as a native JSON value rather than as a string. An array that turns off skill authoring for everyone is included in exactly this form:

```json
[{ "effect": "deny", "action": "skills.authoring" }]
```